Information about people on Claude Platform shows up in two places that a customer's own key doesn't reach. One holds profile pictures, email addresses, and names of the organization's users. The other has fields like `metadata` and `name`, and developers should keep sensitive personal data out of `metadata`. Anthropic's key encrypts both. These two exclusions from customer-managed encryption keys (CMEK) are account data and user profiles.